**Analyze first, then refactor in the same conversation (TypeScript)**

Suppose an agent built with the TypeScript Claude Agent SDK should study an auth module and then rewrite it to use JWT. The prompt "Now refactor it to use JWT" only makes sense if the agent remembers the analysis. Run the analysis as one `query()` with `Read`, `Glob` and `Grep` allowed, which starts a fresh session. Once it has finished, run the refactor as a second `query()` that also allows `Edit` and `Write`. What links the two calls is `continue: true` on the second, which picks up the latest session in the current directory.

```typescript
import { query } from "@anthropic-ai/claude-agent-sdk";

// Call 1 creates the session
for await (const message of query({
  prompt: "Analyze the auth module",
  options: { allowedTools: ["Read", "Glob", "Grep"] }
})) {
  if (message.type === "result" && message.subtype === "success") {
    console.log(message.result);
  }
}

// Call 2 resumes it
for await (const message of query({
  prompt: "Now refactor it to use JWT",
  options: {
    continue: true,
    allowedTools: ["Read", "Edit", "Write", "Glob", "Grep"]
  }
})) {
  if (message.type === "result" && message.subtype === "success") {
    console.log(message.result);
  }
}
```